A sales team can use a connector other than the ones that come pre-configured in Anthropic's sales plugin, provided it is an MCP server in the same category. This works because workflows are written around categories like CRM, email and chat and do not depend on named products. Specific servers are set up in advance in `.mcp.json`, yet another server of the same kind can take their place. Anthropic's term for this design, shared by the plugins in its knowledge-work-plugins GitHub repository, is "tool-agnostic".